Lena is designing a catalog-writing agent for an online furniture shop. It should remember the brand's tone rules and naming habits between batches of product descriptions. Her architecture sketch puts the agent on Claude Models on Google Cloud (Anthropic managed), with its work running in an environment that her team hosts itself.

What she needs is a memory store, the beta Claude Managed Agents feature that keeps information after a session ends. Her sketch has a conflict, however. On Claude Models on Google Cloud (Anthropic managed), memory stores aren't supported for sessions on self-hosted environments.

Lena has to choose on this platform: keep the self-hosted environment and go without memory stores, or run the sessions that need memory on an environment that isn't self-hosted. If she takes the second route, her memory store requests carry the beta header `agent-memory-2026-07-22`.